**Claude 1 and Claude Instant: deprecation timeline**

Claude 1 and Claude Instant are two retired families of Anthropic models. Anthropic notified the developers using them of the upcoming retirement on September 4, 2024, and the retirement took effect on November 6, 2024. In Anthropic's model lifecycle, "retired" means that a model is no longer available for use and that requests to it fail. The two families shared both the notice date and the retirement date.